The invoicing software at Helen's landscaping business no longer suits her, and she wants to find other products that do the same job. She asks her nephew whether Claude has any add-on built for looking up software.

He points her to the Product Hunt plugin in the Claude marketplace, which is described as a way to discover and research software using more than a decade of Product Hunt launch history. Four of its listed tools carry names about searching and finding:

```
find_alternatives
find_investable_startups
search_launches
semantic_product_search
```

Judging by name, find_alternatives is the closest to Helen's question, and search_launches and semantic_product_search are the two with "search" in the name. The name find_investable_startups lines up with another use that the listing describes, shortlisting recent startups for investment research. Helen can install the plugin with "Add to Claude" at claude.com/marketplace/plugins/product-hunt.